A medical writer drafting a two-arm drug trial protocol needs to describe how the final report will show who entered each group, and she isn't sure which characteristics belong there. Anthropic's clinical-trial-protocol skill for Claude Code, in the anthropics/healthcare repository, answers this in its Step 4 operations reference. It tells Claude to write protocol Section 9.4.5 as Table 1, the baseline characteristics table, whose purpose is to demonstrate that the treatment groups are comparable at the start.

The table has three columns: Intervention Arm, Control Arm and Total. Its rows cover demographics (age, sex, race, ethnicity), disease characteristics (duration, stage or severity, baseline primary endpoint value), prior treatments, baseline efficacy measures and baseline laboratory values. Continuous variables appear as mean ± SD and median (range). Categorical variables appear as n (%), a count with its percentage.